**Q: I set `allowed_tools` to `["Read", "Glob", "Grep"]` in the Python Claude Agent SDK to make a locked-down agent. So Claude can't touch any other tool now, correct?**

Not correct. `allowed_tools` (`allowedTools` in TypeScript) is an auto-approve list, and it doesn't remove anything. Your three tools run without prompting, with exceptions such as reads from network paths.

Every tool you left off is still available to Claude. When a call to one of them needs approval, it falls through to the permission mode and to `canUseTool`, your approval callback. In `"default"` mode, having no callback means such a call is denied.

To block a tool outright, list it in `disallowed_tools` (`disallowedTools` in TypeScript).